**Can I strip raw search results out of Claude's API response?**

*My agent only needs the final output, but responses include search blocks that Claude's filtering code already processed.*

Use `response_inclusion`, which needs `web_search_20260318` or later. It governs how search result blocks appear when a completed code execution call in the same response consumed them, as happens with dynamic filtering (Claude running code to filter results). The default, `"full"`, keeps them. With `"excluded"`, those nested pairs of `server_tool_use` and result blocks are removed from the response entirely, which suits agentic workflows that have no use for the raw search content.

```json
{
  "tools": [
    {
      "type": "web_search_20260318",
      "name": "web_search",
      "response_inclusion": "excluded"
    }
  ]
}
```

Results of direct calls, and of code execution calls that paused before completing, are still returned.